**`resource` and `authorization_servers` in protected-resource metadata**

`resource` and `authorization_servers` are fields of OAuth protected-resource metadata (RFC 9728), where a remote MCP server names its authorization server. The Claude for M365 add-ins on a third-party platform (Bedrock, Vertex AI, Foundry, or an LLM gateway) use this metadata only if `resource` is on the MCP server's origin, at the server's path or a parent of that path. From `authorization_servers`, the add-in reads the first entry and no other.